**Picking a model and capping a run in the Python Agent SDK**

A Python Agent SDK run can be bounded with `max_turns` (an `int`), `max_budget_usd` (a `float`) or `task_budget`. Model selection uses the strings `model` and `fallback_model`, while `thinking`, `effort` and `output_format` are set alongside them. Left alone, each of those values is `None`. Only `betas` starts differently, as an empty list. The dataclass that carries this group is `ClaudeAgentOptions`.

```python
options = ClaudeAgentOptions(max_turns=10, max_budget_usd=2.0)
```